The ICD-10 Codes Connector, which opens the ICD-10-CM (diagnosis) and ICD-10-PCS (procedure) code sets to Claude, provides nine tools. In the order given by its Claude marketplace listing, they are:

- `get_hierarchy`
- `get_by_category`
- `get_by_body_system`
- `lookup_code`
- `search_diagnosis_by_code`
- `search_diagnosis_by_description`
- `search_procedure_by_code`
- `search_procedure_by_description`
- `validate_code`

Three of the names begin with `get_`, four begin with `search_`, and the remaining two are the lookup and validation tools.